**Looking on the API keys page and not finding it**

**Q:** I'm on the **API keys** page in the Claude Console, trying to get rid of the retired key that our workspace-management job used. Am I on the wrong screen?

**A:** Yes. The **API keys** page lists Developer API keys, the ones that call Claude through APIs such as Messages, Files, and Managed Agents. A key that manages a Claude Console organization's members, invites, and workspaces is a Console Admin API key, and you delete it on the Console's Admin keys page:

https://platform.claude.com/keys/admin-keys

Since you're replacing the key, do this last: the job should already be running on its new key, with calls that you've seen succeed.